**The `models` list and `upstream_model`**

`models` in the Claude apps gateway's `gateway.yaml` is the admin-curated model list. Every entry has an `id`, a `label` and an `upstream_model` map, which gives the model's ID on each upstream provider. For Claude Opus 4.8, the ID is unchanged on anthropic, anthropicAws and vertex, carries a prefix on bedrock and mantle, and is your own deployment name on foundry.

```yaml
models:
  - id: claude-opus-4-8
    label: Claude Opus 4.8
    upstream_model:
      anthropic: claude-opus-4-8
      bedrock: us.anthropic.claude-opus-4-8
      mantle: anthropic.claude-opus-4-8
      anthropicAws: claude-opus-4-8
      vertex: claude-opus-4-8
      foundry: <your-opus-deployment-name>
```